A home-brewed finance script for a chess-coaching app adds an estimated "summary fee" to every request whose history contains an earlier recap. One recap followed by forty turns gets charged forty times.

That overcounts. The app uses threshold compaction on the Claude Messages API (beta `compact-2026-01-12`), where the API summarizes older context at a token threshold and returns a `compaction` block that the client passes back on later requests. Passing it back re-applies the existing summary, which adds no compaction cost. On those requests the top-level `usage.input_tokens` and `usage.output_tokens` stay accurate.

Only a request that triggers a new compaction gets an entry with `"type": "compaction"` in `usage.iterations`, and only there do the top-level fields omit something. The script can drop its estimate and sum `usage.iterations` on each response, which gives the right total in both cases.